A freelance developer caches her recipe widget's election key, the server value that decides which MCP App copy is newest, in `localStorage` under the host's tool ID. It behaves on claude.ai on the web. Then she opens a saved conversation on her iPhone and sees entries stored under the name "undefined".

On Claude iOS, `hostContext.toolInfo.id` is `undefined` when a stored conversation is rehydrated, so no stable per-instance cache key exists. The widget should detect that case and skip the cache. In TypeScript, with `app` as the `App` instance from `@modelcontextprotocol/ext-apps`:

```ts
const hostContext = app.getHostContext();
const cacheId = hostContext?.toolInfo?.id;
const useCache = cacheId !== undefined;
```

She reads and writes `localStorage` only when `useCache` is true. The cache is an optimization rather than a correctness guarantee, and the server key reaches the widget through the `toolresult` event.